**With `CLAUDE_CODE_RETRY_WATCHDOG` on, will Claude Code wait it out if our organization hits its spend limit?**

No, not since version 2.1.239. `CLAUDE_CODE_RETRY_WATCHDOG` controls Claude Code's persistent retry mode, and the August 21, 2026 release changed how that mode treats two kinds of error: organization spend-limit errors and out-of-credits errors. Previously it waited indefinitely for a reset when it met them. After the change it fails immediately. If an unattended job of yours counted on the mode holding on until the limit reset or credits returned, plan for a prompt failure in those two cases instead. You can confirm your installed version with `claude --version`.